**Q: My client's former spouse is still the beneficiary on an account. I assume the estate brief skill would put that in its top tier?**

It would. In the estate-and-tax-brief skill from Anthropic's Claude for Financial Advisors plugin, the High tier covers two kinds of problem. One is an unfunded trust that holds, or is meant to hold, a meaningful share of the estate. The other is a beneficiary conflict that would actively misdirect an asset, and the skill gives an ex-spouse still on file as one example. Its other example is a minor named with no trust/UTMA wrapper. The skill treats High flags as the most consequential of its three tiers (High, Medium, Low) because these problems fail silently.